**Q: How does the Agent SDK version of Anthropic's commerce-agents shopping agent deal with earlier models?**

The README of `shopping_agent_sdk` lists two behaviors for what it calls earlier models, both differences from the Messages API runtime. First, the host does the grounding: `run_turn` itself runs the reads that the grounding rules call for and appends the results to the message. The terms rule is the exception and stays a prompt rule. Second, closing the turn is done by a hook. On an earlier model, a post-tool-batch hook ends the turn on its chips. If the Claude Code CLI is an older version, the model writes a closing line instead.